Keeping everything in Git is house policy at a fintech analytics startup, so an engineer wants Claude's Slack configuration in version control too, applied by a pipeline on each merge. First he needs to know what that configuration is made of and whether code can write all of it.

The unit to model is the Claude Tag Bundle. Its contents come in five kinds: instructions, repositories, plugins, credentials and domain entries. The Claude Tag API, in beta for Claude Enterprise organizations only, reads and changes Bundles.

His pipeline can't own every Bundle, though, because some Bundles' contents can be changed only in claude.ai. The on-call Bundle, Bundles with an unsupported attachment and Bundles that Claude Tag manages for itself are the cases to plan for. For those, the pipeline should hand the change to a person who can edit that Bundle in claude.ai.